**Anthropic Python SDK 0.6.0: exponential backoff**

Version 0.6.0 of the Anthropic Python SDK (anthropic-sdk-python), released 2023-11-08, adjusted the client's retry behavior to use exponential backoff. Under exponential backoff, the wait before each new attempt at a failed request grows exponentially instead of staying fixed. The adjustment was one of several client features in that release, alongside access to raw response objects and binary returns.